**Eight tools for Zoom whiteboards**

Eight tools cover whiteboard work over MCP, according to the Whiteboard MCP tools reference in the partner-built Zoom plugin for Claude, kept in Anthropic's knowledge-work-plugins repository. Five create a board: `create_a_whiteboard`, `create_a_whiteboard_by_script`, `create_a_whiteboard_for_brainstorming`, `create_a_whiteboard_for_meeting_summary` and `create_a_whiteboard_for_strategy_analysis`. Two read: `list_whiteboards` and `get_a_whiteboard`. One changes metadata: `update_a_whiteboard_metadata`. The server exposing all eight is Zoom Whiteboard MCP.